A shared computer left signed in to Claude for Government calls for two steps, because revoking the Claude session alone may still let the next person back in through the agency's identity provider with no password. The second step is asking the agency's identity team to end the single sign-on session. Before that, the user should revoke the Claude for Government session remotely from the **Sessions** tab in the web portal.